**Clinic scheduling screens, Claude Opus 4.8, no design direction given. Will the default look do?**

Probably not. Healthcare is one of the areas where the default design style of Claude Opus 4.8 (warm cream backgrounds, serif display type, a terracotta or amber accent) is a poor fit, along with dashboards, dev tools, fintech and enterprise apps. The default is also persistent, so you have to override it on purpose.

Two approaches work reliably. The first is a concrete alternative spec that names the colors, typography and layout you want, which the model follows precisely. The second is to have the model propose several visual directions before it builds anything, then implement only the one that gets picked.